**How far does delegation scale in Claude Code? Can subagents spawn subagents?**

Yes. Claude Code subagents, the isolated assistants that each run in their own context window, can nest up to five levels deep. For larger jobs, dynamic workflows orchestrate tens to hundreds of background agents, and you do not have to specify every detail of the subagent architecture yourself. In those workflows the orchestration plan and the intermediate results are held in script variables instead of in Claude's context window. Anthropic says this arrangement is what allows the scale without losing instructional fidelity.